The message that `inference_data_privacy` isn't a valid field comes from the Admin API's attach and detach requests for External Storage, which is customer-owned storage used with Enterprise Frontier Safeguards (EFS, beta). It is how those two requests respond when the beta header wasn't sent, so add the header and try again. One case needs outside help: if your organization has EFS access, the header is present, and the message still appears, contact your Anthropic account team.